**Questions and answers: what `debug-model` asks Claude to check**

*Where does this command come from?*
It is a slash command in the financial-analysis plugin of anthropics/financial-services, the GitHub repository that Anthropic titles Claude for Financial Services.

*Which errors is Claude told to look for?*
The command names five: broken formulas, balance sheet imbalances, hardcoded overrides, circular references and logic errors. Claude is directed to audit the financial model for each of them.

*Does the audit stop at that list?*
No. The same sentence of the command goes on to say that the audit includes "the full model-integrity checks (BS balance, cash tie-out, roll-forwards, model-type-specific bugs)". BS there abbreviates balance sheet. The word "full" matters: the command requests the complete set of integrity checks, covering whether the balance sheet balances, the tie-out of cash, the roll-forwards, and bugs particular to the type of model under review.

*How does Claude know which model to audit?*
That depends on what the user supplies. When a file path accompanies the command, Claude is to use that path. When no path is given, Claude is to ask the user which model should be reviewed.

*Can the result be treated as final?*
The README of anthropics/financial-services says that its agents draft analyst work product, such as models, memos, research notes and reconciliations, for review by a qualified professional. It also says that nothing in the repository is investment, legal, tax or accounting advice, and that verifying outputs is the user's responsibility.